**Q: My Claude Code hook has `"matcher": "mcp__memory"` and never fires. Shouldn't a prefix catch all the tools from that MCP server?**

A bare prefix catches nothing. A matcher made only of exact-match characters (letters, digits, `_`, `-`, spaces, `,` and `|`) is compared as an exact string. `mcp__memory` falls in that group, and because MCP tools are named `mcp__<server>__<tool>`, no tool has that exact name.

Append `.*` to the server prefix, which turns the matcher into a regular expression:

```json
"matcher": "mcp__memory__.*"
```

The `.*` is required. A hyphen in the server name doesn't change this: `mcp__brave-search` is still an exact string that matches no tool, and `mcp__brave-search__.*` is the form that matches every tool from that server.